A freelance marketing consultant attached a slide deck while asking Claude in Word to draft a campaign brief. Afterward he cleared the chat history in the sidebar and assumed that the deck and the discussion were now gone everywhere.

That assumption is wrong. He uses Claude for Word signed in with a Claude account and connected directly to Anthropic. In that setup the add-in sends his conversations to Anthropic, including the content Claude reads from the open document and any files he attaches. Clearing chat history removes only the copy in his browser. It does not delete the messages or attached files that Anthropic keeps.

Backend deletion follows its own schedule: inputs and outputs are deleted within 30 days of receipt or generation, apart from the cases outlined in the article "How long do you store my organization's data?". He should decide what to attach with that in mind.